**Effort names mean different things on Sonnet 5 and Sonnet 4.6**

Effort levels, the values that tune Claude's intelligence versus token spend, do not line up by name across these two models. As a rough guide for migration:

| Claude Sonnet 5 | Comparable Claude Sonnet 4.6 level |
|---|---|
| `medium` | `high` |
| `high` | `max` |

The comparison is about intelligence and is approximate. Benchmarks between Claude Sonnet 5 and Claude Sonnet 4.6 should pair runs by observed thinking length, not by the effort label.